**Deciding what to do after a Zoom WebSocket closes**

When a connection to Zoom ends, its close code points to the right response. Reconnecting fits two codes: 1001, "going away", where the server is shutting down, and 1006, an abnormal closure tied to a network issue. A policy violation, 1008, calls for checking whether the token is valid. Code 1011 marks an internal server error and should be retried later, while 1000 is a normal closure and a clean shutdown. These five common codes come from `connection.md`, the websockets skill reference of the partner-built Zoom plugin in Anthropic's knowledge-work-plugins repository on GitHub.